# Briefing: Feature Helpers in the Zoom Video SDK for Linux

**What they are.** In the Zoom Video SDK for Linux, as the video-sdk skill of the partner-built Zoom plugin (anthropics/knowledge-work-plugins) lays it out, a helper is the object that controls one feature. Helpers are requested directly from the SDK object, without passing through the session or a user.

```cpp
IZoomVideoSDKAudioHelper* audio = sdk->getAudioHelper();
IZoomVideoSDKVideoHelper* video = sdk->getVideoHelper();
IZoomVideoSDKShareHelper* share = sdk->getShareHelper();
IZoomVideoSDKChatHelper* chat = sdk->getChatHelper();
IZoomVideoSDKRecordingHelper* rec = sdk->getRecordingHelper();
IZoomVideoSDKLiveStreamHelper* stream = sdk->getLiveStreamHelper();
IZoomVideoSDKLiveTranscriptionHelper* trans = sdk->getLiveTranscriptionHelper();
IZoomVideoSDKCmdChannel* cmd = sdk->getCmdChannel();
```

The last getter differs in naming: `getCmdChannel()` gives an `IZoomVideoSDKCmdChannel*`, which carries custom command messages between participants.

**Recording, streaming and transcription.** Each has its own start method. Cloud recording begins with `startCloudRecording()` on the recording helper, a live stream with `startLiveStream()` on the live stream helper, and real-time transcription with `startLiveTranscription()` on the live transcription helper.

**Checking permission before recording.** The plugin's navigation example does not start recording unconditionally. It asks `canStartRecording()` first and proceeds only on `ZoomVideoSDKErrors_Success`:

```cpp
if (rec->canStartRecording() == ZoomVideoSDKErrors_Success) {
    rec->startCloudRecording();
}
```

**Raw audio.** In that same example, `audio->startAudio()` is followed by `audio->subscribe()`, the call that enables raw audio callbacks.

**Incoming messages.** Chat and commands are received through delegate callbacks, which are methods the application implements for the SDK to call. New chat messages trigger `onChatNewMessageNotify()`, and commands trigger `onCommandReceived()`.